**Q: I saw `claude-mythos-5-2` mentioned somewhere. Is it a step above Claude Fable 5.2, and can anyone use it?**

No on both counts. Claude Mythos 5.2 (`claude-mythos-5-2`) has the same capabilities as Claude Fable 5.2 (`claude-fable-5-2`). Access is where they differ. Claude Mythos 5.2 is available only to organizations verified through Anthropic's verification programs, and the Cyber Verification Program is one example. Claude Fable 5.2 is open to all customers and is Anthropic's most capable model with that availability. If your organization has not been verified through one of those programs, Claude Fable 5.2 is the model you can use for that level of capability.